**I'm brand new to calling Claude from code. Does the Claude Academy course on Amazon Bedrock start with the basics, or does it assume I've already sent requests?**

It teaches the basics. The "Working with the API" part of "Claude with Amazon Bedrock" begins with a lesson on accessing the API and another on making a request. Six more lessons follow: multi-turn conversations, system prompts, temperature, streaming, controlling model output and structured data. After the structured data lesson comes the quiz on working with the API, which is listed at 3 minutes and is the first of the course's quizzes. The next lesson after that quiz is "Prompt evaluation".